A software tester who trades as a hobby has a strategy with a fine historical result, and she suspects that she has tuned it so tightly to past prices that it only fits them. That problem is called overfitting. TextToQuant, a backtesting plugin in the Claude marketplace, can stress test a strategy from Claude in four ways: parameter sweeps, walk-forward tests, multi-asset checks and an overfitting verdict. The verdict uses two measures, Deflated Sharpe and PBO. She can sweep the strategy's parameters, run a walk-forward test, check the rules on several assets, and then read the overfitting verdict, which speaks directly to her suspicion.